**I've been digging through the error body from Anthropic's OAuth token endpoint to learn why my AWS workload was rejected. Am I parsing it wrong?**

Probably not. When a Workload Identity Federation exchange at `https://api.anthropic.com/v1/oauth/token` fails, the response can be an opaque `401` `authentication_error` with the message `Authentication failed`. That response doesn't explain the denial.

The deny reason appears in the Claude Console, on the authentication history page at `platform.claude.com/keys/workload-identity?tab=history`. Two causes are worth knowing as you read it. For tokens issued by AWS STS, the most common one is an `iss` claim that doesn't exactly match the registered `issuer_url`. For EKS projected tokens, it is an `aud` claim that doesn't match the federation rule.